Once a GitHub Actions job runs past the lifetime of its Anthropic access token, the SDK refreshes, and under Workload Identity Federation (WIF) that refresh needs an up-to-date GitHub JWT. Three approaches supply one: repeat the step that writes `ANTHROPIC_IDENTITY_TOKEN_FILE` at intervals, wrap that step in a background loop, or skip the file path and give the Anthropic SDK a token provider, an option unavailable in Java. All three rely on one property: for the whole job, new tokens can be requested from `ACTIONS_ID_TOKEN_REQUEST_URL`.